`ANTHROPIC_BASE_URL` and the proxy setting of the Kubernetes dispatcher are unsafe to edit live in self-hosted Claude Managed Agents. The dispatcher manages sandboxes, and changing either value while it runs can lead it to delete sessions' files. Stop the dispatcher first, then make the change. The warning comes up during network preparation for upgrades from 0.16.0 or earlier, when traffic to or from the server passes through a proxy, firewall, or model gateway.